**Q: Cleanup sprint. Retired EFS keys and buckets: safe to disable?**

Not until they expire. Anthropic still needs an old key or bucket for the data already stored under Enterprise Frontier Safeguards (EFS, in beta). On Claude Models on Google Cloud (Google managed), a platform that replaces its key or bucket must keep the old one working until it expires. A matching rule covers keys and buckets that an end customer holds, which are set on a user profile with the beta data controls API. After one is replaced, removed, or turned off through that API, its holder must keep it working in Google Cloud, so pass that requirement on to the end customer.